**The test word for a copied plugin hook**

A test word is a word added temporarily to the message that a copied hook script blocks with. It tells a hook defined in a remote machine's Claude Code managed settings apart from the plugin's original hook. Start a new Claude Desktop SSH session as a user the hook applies to, then try a harmless action that should be blocked. The test passes when the block message contains the word, which you then remove from the script. On failure, recheck the variables, the programs and the script folder's permissions.